Devi maintains a shared Terraform module and cannot remember whether a certain teammate is an administrator or a developer in their Anthropic API organization. She wants a lookup that accepts either role, and she wonders what happens if a caller passes no roles at all.

In the Anthropic Terraform provider (public beta), the `anthropic_organization_user` data source takes a `roles` list inside `find_one_by`. It filters to items whose `role` equals one of the supplied values. The filter is repeatable, and the values are OR'ed together, so a User matches by holding any one of them:

```hcl
data "anthropic_organization_user" "teammate" {
  find_one_by = {
    email = var.teammate_email
    roles = ["admin", "developer"]
  }
}
```

An empty list matches nothing. Devi therefore cannot treat `roles = []` as a way to say "any role".